**So the biggest payoff from Claude Cowork is just getting through existing work faster?**

Not according to Anthropic's deployment guide. It says functional leads tend to see the biggest return elsewhere, in work that mattered but was never a P0 (a top priority) and that wasn't happening because nobody had time for it.

The guide gives three cases. A legal team wanted regulatory monitoring across forty jurisdictions but couldn't staff it. Sales managers wanted per-account dashboards but couldn't get engineering cycles for them. Marketing always meant to run a quarterly competitive sweep. Speed is one of the benefits the guide lists for Cowork, but it calls this added capacity the more interesting effect.